Claude Platform workspaces that use Enterprise Frontier Safeguards (EFS, in beta) keep Sealed Safety Data in the customer's own bucket for a retention period of up to 28 days after the request is sent. Sealed Safety Data covers prompts, responses, and model reasoning, encrypted in Anthropic's format. EFS requires customer-owned storage for this category on Claude Platform, while customer-owned storage for Transcripts and Safety Cases is optional there.